**Deployment target and setup authentication for an MCP tunnel**

Deployment target and setup authentication are the two decisions behind installing an MCP tunnel, Claude Platform's research preview link to private Model Context Protocol (MCP) servers. For the target, use the Anthropic Helm chart on Kubernetes, or Docker Compose on a single host or for local testing. For authentication, programmatic access through Workload Identity Federation suits teams with an OIDC identity provider (a Kubernetes cluster, cloud IAM or SPIFFE). Manual credentials suit testing, or having no such provider.